A freelance protocol writer is about to generate the operational part of a drug trial protocol and wonders how long it should run and what comes first. Anthropic's clinical-trial-protocol skill, a Claude Code skill in the anthropics/healthcare repository, gives Claude line budgets in its step file `04-protocol-operations.md`.

Section 10, "Supporting Documentation and Operational Considerations," is written at about 400 lines. Its first three subsections are 10.1 Informed Consent Process at 50 lines, 10.2 Study Discontinuation and Closure at 50 lines, and 10.3 Confidentiality and Privacy at 40 lines. After those come 10.4 Future Use of Stored Specimens and Data at 30 lines and 10.5 Key Roles and Study Governance at 40 lines. The skill's README says protocols are developed in modules to stay within output limits.